**Listing Claude skills with a Foundry API key**

Someone who uses Claude through Microsoft Foundry lists skills by sending the Foundry key in an `api-key` header. That differs from the direct Claude API example, which uses `Authorization: Bearer`. The Foundry resource forms the first part of the hostname, and the path is `/anthropic/v1/skills`. This is the Foundry route to List Skills, the beta `GET /v1/skills` endpoint.

```bash
curl https://$ANTHROPIC_FOUNDRY_RESOURCE.services.ai.azure.com/anthropic/v1/skills -H 'anthropic-version: 2026-10-21' -H "api-key: $ANTHROPIC_FOUNDRY_API_KEY"
```